# Annotated commit history of an agent definition file

These commits track a CreateAgent body for Claude Managed Agents (beta) as an illustrative research agent took shape.

**1. "Shorten name, move prose to description."** The required `name` must be 1-256 characters, and ours held a whole paragraph. The paragraph moved to the optional `description`, which allows up to 2048 characters. Instructions stayed in the optional `system` field, capped at 100,000.

**2. "Trim metadata."** We cut the pairs to the maximum of 16 and checked keys against 64 characters and values against 512.

**3. "Switch model to object form."** The bare string `"claude-opus-5-6"` was valid, but the team plans to tune the agent. Speed, effort and inference geography are set through the object `{id, speed?, effort?, inference_geo?}`, so `model` now uses it.

**4. "Turn off both web tools."** In the `agent_toolset_20260401` toolset, a tool is disabled by naming it in `configs`. The default permission policy lives separately in `default_config`.

**5. "Fix 400 on subagents."** An earlier draft disabled `inline_agents` with an empty `predefined_agents` list, which returns a 400. We added an entry. The list holds up to 20, `inline_agents` is enabled by default, and enabled `workflows` accept the same two optional settings.

Here is the file after commit 5, with the long text fields and metadata left out:

```json
{
  "name": "research-lead",
  "model": { "id": "claude-opus-5-6" },
  "tools": [{
    "type": "agent_toolset_20260401",
    "default_config": { "permission_policy": { "type": "auto" } },
    "configs": [
      { "name": "web_search", "enabled": false },
      { "name": "web_fetch", "enabled": false }
    ]
  }],
  "multiagent": {
    "type": "multiagent_20261001",
    "subagents": {
      "type": "enabled",
      "predefined_agents": ["agent_abc123"],
      "inline_agents": { "type": "disabled" }
    }
  }
}
```